**Worked Example: Building a Full Compliance API Sandbox**

An engineer wants to test an exporter that reads the Compliance API's Activity Feed (the event log) and also retrieves chats and session transcripts. A standalone Claude Console organization with a new Admin API key would have been enough for the feed alone, with no Claude Enterprise organization involved. Because the exporter touches content endpoints, she needs an Enterprise sandbox linked with a Console organization under a shared parent.

**Provisioning.** She asks her Anthropic representative to set up a Claude Enterprise sandbox organization.

**Creating the Console side.** At `platform.claude.com` she creates a Claude Console organization herself, entering the same email address as for the Enterprise organization.

**Linking.** Signed in to claude.ai as the Enterprise organization's primary owner, she opens **Organization settings**, goes to the Organization and access page, and looks for **Merge organizations**.

The section is absent on her first visit. It shows up only for an organization that has both a parent organization and a verified domain. It also stays hidden for hybrid deployments and for organizations whose parent is enrolled in Centralized Management. Her organization has a parent and neither exclusion applies, so the domain is the cause. She completes the **Verify your domain(s)** step from the SSO setup instructions, returns to the page, and links the two organizations.

**Enabling and querying.** She follows the same enablement process that production organizations use. An Admin API key lets her test the Activity Feed, and a Compliance Access Key lets her test the chat, file, project, and session endpoints.